Four required fields on the claude-for-manufacturing plugin's supplier bid record track provenance. `received_via` says how the bid arrived: `email`, `pdf`, `spreadsheet` or `pasted`. `source_ref` gives the file name and page, the sheet and row, or the email subject and date. `ingested_at` is when the record was written. `received_at` comes from the email header or the file, and it is null with the reason when nothing dates the bid.